**ngrok plugin: login and IP allowlists**

The ngrok plugin in the Claude marketplace can be used to place access controls in front of an application. Its listing says a user can ask Claude to "put Google/Microsoft login or an IP allowlist in front of any app." The two options are a sign-in step through Google or Microsoft, or an IP allowlist, meaning a list of the network addresses that are permitted to reach the app.